**Q: Why does the Anthropic C# SDK run tests on `net472`, and which .NET SDK do I need to build it?**

The libraries in anthropics/anthropic-sdk-csharp multi-target modern .NET plus `netstandard2.0`, meaning they are compiled for more than one target framework. To build them, use a .NET SDK at least as new as the newest target framework. Tests run both on .NET and on `net472`. The `net472` run, which happens on Windows in CI, is the one that exercises the `netstandard2.0` build. With both runs in place, both sides of a `#if` block get tested somewhere.